**Greenfield harness or dig through the repo first?** I need per-case data to hill-climb a Claude-powered contract summarizer, and honestly coding from scratch feels quicker.

Dig first. Hill-climbing, the cycle of editing the app and rerunning a fixed eval, needs each case's full transcript, `model`, `usage` and grade saved on every run. The `/claude-api hillclimb` flow has you search the codebase for an existing runner or wrapper for this eval that already persists those fields, and it puts that search ahead of building anything new. If one turns up, reuse it. Run it once, or open a recent results file, to confirm what it writes.